# Which Masnet skill fits a procurement question?

The Masnet plugin for Claude, which works with Chile's public procurement, has four skills for looking things up and analyzing them. The subject of the question decides which one applies, according to the skill descriptions in the Claude marketplace.

**If the question is about tenders or opportunities,** the matching skill is masnet-licitaciones. It searches, reviews and evaluates Mercado Público tenders (licitaciones) in Masnet. A person who wants to see the tenders that close soon, or those kept in a folder or under a tag, is asking for this workflow.

**When the question concerns what a tender demands,** masnet-bases-y-kim applies. This skill reads the requirements set out in a tender's bases (the tender documents), its annexes and its forum. It also asks questions of KIM, which is Masnet's document assistant and gives its answers with citations.

**For questions about price,** the skill is masnet-mercado-y-precios, which analyzes prices and the market of Chile's public procurement. Its description covers what price to bid on a line, whether the person's price is competitive, and how much is paid for a product.

**Where purchase orders are the subject,** masnet-ordenes-de-compra looks up Mercado Público purchase orders (órdenes de compra) with Masnet. It works in two directions: the orders that the company receives and the orders that an agency issues. Asking how many of one's own orders have arrived is a case for this skill.